The password vault at a recruiting-software firm holds a secret that begins with `sk-ant-admin01-...`. A developer planning a spending report wants to know how far it reaches, and whether an old and a new report can share it.

That prefix marks an Admin API key, the credential type used by Claude Console (Claude Platform) organizations for usage and cost data. It works with two reporting APIs: the Usage and Cost Analytics API, which is in beta, and the legacy Usage and Cost API. Another Admin API credential would serve for both as well. The firm can therefore authenticate its old report and its new one the same way.

A third option is closed to the firm. The legacy cost and usage endpoints of the Claude Enterprise Analytics API are not available to Claude Console organizations.